**How tab-management results differ from other browser use results**

Most members of the Claude API's browser use toolset answer Claude with text, images, or both, and they have the option of attaching one more block of a browser-specific type. The members that manage tabs reverse the pattern and send back that browser-specific block with no text or images beside it. In either case it sits in the `content` of the `tool_result`, at most once, and its type is `browser_state`.